Before switching the Claude model behind a recipe-tagging service, Olu wants to run every test case he has. He has been putting it off because the full run sends many requests and the bill adds up.

The full eval suite, meaning all of the cases with their expected answers, should run whenever the prompt or the model changes, and the Batch API on Claude Platform is the way to send it. The Batch API runs the requests for half the usual price for input and output tokens. In exchange, Olu collects the answers later, usually within the hour, which suits a run that no one is waiting on. A batch not done within 24 hours expires, and an expired request has no answer, so he should confirm that the run came back complete before he scores it.